An average on a marathon-coaching app's admin page is too low. The Go code reads a number from each Claude API response, and responses that never included the number are being counted as zero.

In the Anthropic Go SDK, response fields are ordinary values with no pointers or wrappers, so an absent or `null` property becomes its type's zero value. An illustrative response struct `Animal`, with `Name`, `Owners` and `Age` fields, shows the effect:

```go
raw := `{"owners": 1, "name": null}`
var res Animal
json.Unmarshal([]byte(raw), &res)

res.Owners // 1
res.Name   // ""
res.Age    // 0

res.JSON.Owners.Valid() // true
res.JSON.Age.Valid()    // false
```

Each response struct has a `JSON` field of per-property metadata. Its `.Valid()` method is true only when the property was present, non-`null` and unmarshaled successfully, so the app should average only those values.